**The user message dict for streaming input (Python Agent SDK)**

The user message dict is the item an async generator yields when it feeds `ClaudeSDKClient.query()` in the Python Agent SDK. It has two top-level keys: `"type"`, set to `"user"`, and `"message"`, which holds a nested dict. That inner dict contains `"role"`, also set to `"user"`, and `"content"`, which carries the prompt.

```python
async def message_stream():
    yield {
        "type": "user",
        "message": {"role": "user", "content": "Should we be concerned about these readings?"},
    }
```

Calling `await client.query(message_stream())` on a `ClaudeSDKClient` sends it.